**I use `uv` all day. For anthropic-sdk-python, am I right that I'm still meant to go through the repo's scripts for tests and linting instead of calling `uv` myself?**

Yes. The entry points are `./scripts/{bootstrap,format,lint,test}`, and the repository's CLAUDE.md says always to use them to format, lint and run the tests. Any pytest arguments are passed through `./scripts/test`. The scripts themselves run through `uv`, but a contributor calls `uv` directly in only two situations: to add a dependency or to run an ad hoc script. Calling it directly to format, lint or test is ruled out.